**We're porting our Claude agent from TypeScript to Rust. I took it for granted that every SDK ships the tool runner, but I can't find it. Am I missing something?**

You aren't missing anything: the Rust SDK doesn't have a tool runner. That beta helper, which runs tools when Claude calls them, handles the request/response cycle and manages conversation state, is available in the Python, TypeScript, C#, Go, Java, PHP and Ruby SDKs.

In Rust, use the manual tool-use loop instead. Your own code handles the tool calls, the tool results and the conversation management that the runner took care of in your TypeScript version.